**Q: So our threat model in Claude Security reads differently than it did last week, and nobody on the team remembers touching it. Is there an event somewhere that would show the edit?**

There is. A threat model is one kind of knowledge document in a Claude Security scan project, and a change to such a document appears in the Claude Compliance API activity feed as `claude_security_knowledge_document_updated` (object `ClaudeSecurityKnowledgeDocumentUpdated`).

```
GET /v1/compliance/activities?activity_types[]=claude_security_knowledge_document_updated
```

Each event has `actor` (who made the change), `memory_id` (the memory ID of the changed document, such as "mem_..."), `scan_project_id` and `workspace_id`, plus an optional `memory_version_id`. If the text went back to an earlier version, check the separate type `claude_security_knowledge_document_version_restored` too.